**Getting log and status changes to Claude without a prompt**

For Claude to learn of a new error-log line during an interactive Claude Code session without anyone telling it to look, a plugin can keep a command such as `tail -F ./logs/error.log` running in the background until the session ends. Its printed output arrives as notifications. The shell starts it in the session's current working directory, unsandboxed and with your full user permissions. This component type is called a monitor.